**What `disableFeatureDiscovery` changes at first start**

`disableFeatureDiscovery`, a boolean managed-configuration key in Claude Desktop on 3P (third-party deployments) since version 1.21459.0, does more than hide feature announcements. In Claude Desktop, setting it to true also skips the question about a new user's role at first start, along with the guided setup of plugins and connectors that comes after that question. The guided setup isn't removed. A user can launch it by entering this command:

```
/setup-claude
```